**`GET` and `DELETE` requests for Claude Tag domain entries**

`GET /domains` returns a Claude Tag Bundle's domain entries, its allow and block entries, as a paginated list. `GET /domains/{domain_id}` returns just one of them. `DELETE /domains/{domain_id}` deletes the entry and responds with its ID in `bundle_domain_id`, which Java spells `bundleDomainId`, PHP spells `bundleDomainID`, and C# and Go spell `BundleDomainID`. The paths extend `https://api.anthropic.com/v1/organizations/claude_tag/bundles/{bundle_id}`. The Claude Tag API is a beta restricted to Claude Enterprise organizations.